The `usage` object of a retry with a redeemed fallback credit looks like the sample below. Fallback credit is a Claude Messages API beta that lets a retry on another model pay the cache read price for content that the first model read from its cache.

```json
{
  "input_tokens": 32,
  "cache_creation_input_tokens": 0,
  "cache_read_input_tokens": 100000,
  "output_tokens": 264,
  "fallback_credit": { "status": { "type": "redeemed" } }
}
```

All 100,000 credited tokens appear as cache reads and none as cache writes. The 32 input tokens and 264 output tokens are billed as usual.